**In Anthropic's corporate-legal plugin, what's the difference between a command and an agent? They both seem to do legal work.**

The difference is what triggers them. In the Corporate Counsel Plugin (`corporate-legal`, in Anthropic's claude-for-legal repository), a command runs when you invoke it, and it is meant for the time you spend working a matter. You type something like `/corporate-legal:closing-checklist` or `/corporate-legal:tabular-review`, and it runs then. An agent runs on a schedule instead, and its job is to cover, in the README's words, "what moves while you're not looking." The plugin's README lists one scheduled agent, dataroom-watcher, which belongs to the M&A module and monitors the virtual data room on a weekly default cadence.